**A shared 10-minute wait for subagent chains in `claude -p`**

Ten minutes is the single wait that `claude -p` allots to a background subagent together with the subagents it waits for, when `CLAUDE_CODE_FORK_SUBAGENT=0` is set. Claude Code adopted that count in version 2.1.328 on November 19, 2026. In that release, waiting for their own subagents also became the default for subagents under this setting in `claude -p`, the Agent SDK, desktop and VS Code. The variable to raise for a longer chain is `CLAUDE_CODE_PRINT_BG_WAIT_CEILING_MS`.